**Keeping workflow instructions next to the service**

Some tasks, such as reviewing code or processing documents, recur often and involve multiple tools or reference material. The author of a Model Context Protocol (MCP) server may want the instructions for those tasks to stay alongside the service they explain. Clients benefit as well, since metadata is enough to learn which workflows exist, and the full instructions and supporting files can wait until they are required. Serving Agent Skills through the MCP Skills extension (`io.modelcontextprotocol/skills`) fits this need.